**Where an exchange with Claude in Slack can be read later**

Reading what was said to Claude in Slack means going to the conversation or to its transcript, because no admin page lists those messages. A member of the channel can open the thread where Claude did the work and read it there. An organization can also read the transcript of the session, provided it is on the Enterprise plan and has enabled the Compliance API, which serves those transcripts. Both routes apply to Claude Tag, the product that lets a team tag Claude into its Slack channels.